**Q: I'd like a blockquote-style bar down just the left side of some text in my Claude Code mod. I figured `Box` borders always go all the way around. Any option for this, or other non-standard borders?**

Use `borderStyle: 'quote'` on the `Box` element. In the terminal it draws a bar, `▎`, down the left side and blank cells on the other three sides, so the top edge is blank.

Three other `borderStyle` values depart from solid lines in the terminal:

- `'classic'` uses the ASCII characters `+`, `-` and `|`, with the top edge `+--+`.
- `'arrow'` draws arrows that point into the `Box`, with the top edge `↘↓↓↙`.
- `'dashed'` draws dashed lines (`╌╌`) and leaves the corners blank.

A name that `borderStyle` doesn't recognize leaves the `Box` with no border.